A company with no Claude organization yet can create one after opening its vendor's link to Anthropic's Verification Portal, choosing **Company or organization**; a company that has one signs in to it. Next, the organization gets tied to the user profile at the vendor with a click on **Link profile**. The portal offers a list of programs, and the application starts from **Enterprise Frontier Safeguards**, a beta program. Should the form ask how the company is applying, the answer is **From a platform's link**, because the portal refers to vendors as platforms or partners.